# Choosing How to Reach UI State in the Email Agent Demo

UI state in the email agent demo (anthropics/claude-agent-sdk-demos, TypeScript) is persistent structured data identified by a state ID. The demo offers several routes to it, and the fitting one depends on where the calling code runs.

**Inside a backend action or listener.** Use the context object:

```typescript
const state = await context.uiState.get<MyState>(stateId);
await context.uiState.set(stateId, newState);
```

Here `MyState` stands for the interface that describes the data. The first line reads the state, and the second sets or updates it.

**Over HTTP, with a known state ID.** Three methods share one path:

| Goal | Request |
|---|---|
| Fetch the state | `GET /api/ui-state/:stateId` |
| Update it | `PUT /api/ui-state/:stateId` |
| Delete it | `DELETE /api/ui-state/:stateId` |

**Over HTTP, to discover what exists.** Three endpoints return lists:

| Goal | Request |
|---|---|
| All UI states | `GET /api/ui-states` |
| UI state templates | `GET /api/ui-state-templates` |
| Component templates | `GET /api/component-templates` |

The spelling matters: the plural `ui-states` lists everything, while the singular `ui-state` is followed by an ID.

**From a component, to run an action.** When the change should go through an action's handler, the client sends a WebSocket message to the server:

```typescript
{
  type: 'component_action',
  instanceId: string,
  actionId: string,
  params: Record<string, any>
}
```

This message has no `stateId` field. It names the component instance, the action and the action's parameters, and the action's handler picks the state that it reads and writes through `context.uiState`.